It is the end of the semester, and three students are leaving a civil rights clinic. Their supervisor, Dmitri Haile, needs the incoming students to inherit every open date, and he wants urgent work to reach his desk first.

Several skills in the legal-clinic plugin (anthropics/claude-for-legal) draw on the deadlines tracked by /deadlines in deadlines.yaml. `/semester-handoff` reads that file to identify all active deadlines across the departing students' cases, and each handoff memo carries those deadlines forward. `/status` reads the same file for a given case and includes its upcoming deadlines in the output, which helps a new student get oriented.

For Dmitri's review pile, the behavior is conditional. If formal review is enabled, deadlines near their cutoff get priority in `/supervisor-review-queue`.